**Q: Wouldn't it make sense to skim the applications first so the criteria reflect who's really out there? I assumed hiring-screener worked that way.**

A: It works the other way round. The rubric reference for the hiring-screener skill, in Anthropic's Small Business plugin, instructs Claude: "Do not read resumes before the rubric exists." The rubric is the list of things the job actually requires. The reason given is that once the candidates have been seen, the rubric gets written to fit whoever looked good. The reference calls that exactly backwards and impossible to defend later, so the criteria are settled first and the resumes are opened afterward.